**Timeline: One Zoom Recording from Meeting End to Your Bucket**

This sequence follows the Recording Download Pipeline in the partner-built Zoom plugin for Claude (repository anthropics/knowledge-work-plugins), which moves Zoom Meeting cloud recordings into your own storage.

**Before any meeting.** Four things must be in place: cloud recording is enabled, a webhook endpoint exists to receive Zoom's event notifications, a storage bucket (S3, GCS, Azure or similar) is available, and the `recording:read` scope is granted.

**Step 1.** The meeting ends, and Zoom completes the cloud recording.

**Step 2.** Your endpoint receives the `recording.completed` webhook. The plugin's example handler reads `event` and `payload` from the request body. If `event` equals `recording.completed`, it pulls `uuid`, `recording_files`, `host_email` and `topic` out of `payload.object` and loops over `recording_files`. It answers with HTTP 200.

**Step 3.** Each file is downloaded via the API. Every entry in `recording_files` has a `download_url`, along with `file_type`, `file_extension` and `recording_start`. The examples fetch it with axios, using a bearer access token:

```javascript
const response = await axios({
  method: 'GET',
  url: file.download_url,
  headers: { 'Authorization': `Bearer ${accessToken}` },
  responseType: 'stream'
});
```

For large recordings, streaming avoids memory issues. The plugin's large-file version also adds `maxContentLength: Infinity` and `maxBodyLength: Infinity` to the axios options, and it reports progress by adding up the bytes from `data` events and comparing the total with the `content-length` response header.

**Step 4.** The stream is uploaded to your storage.

**Step 5 (optional).** Once the upload has succeeded, the recording can be deleted from the Zoom cloud.